# Design note: three clocks and one ID in programmatic tool calling

In programmatic tool calling on the Claude API (code execution version `code_execution_20260120` or later, on supported models such as `claude-opus-5-6`), Claude's code pauses whenever it calls one of our tools and waits for our result. The code runs in the same kind of container that code execution uses. This note records how our client handles container state and time.

**Container ID.** Each request gets a new container unless we reuse one. Responses return the ID in the `container` field, next to an `expires_at` timestamp, and sending the ID on the next request keeps state. When a programmatic call is waiting for our result, the ID is required, and the API rejects a request that omits it. Our client therefore stores it from every paused response.

**Clocks.**

| Duration | Starts from | Effect |
|---|---|---|
| About 4 minutes | Claude's code making the tool call | The pending call times out, raising `TimeoutError` inside the code. |
| About 5 minutes | Container inactivity | The container is checkpointed. A request with its ID inside the 30-day window restores it. |
| 30 days | Container creation | The container expires. |

**What `expires_at` does not tell us.** It is a shorter rolling value, so it does not report the 30-day limit. On a paused response it also falls after the pending call times out, so it is not our deadline for returning a result.

**Decisions.** Tool handlers must finish well inside 4 minutes, because that clock is already running before the paused response reaches us. To judge the 30-day limit, we record when each container was created.